**Which beta header for Managed Agents memory store calls?**

Send `agent-memory-2026-07-22` on the Claude API, on Claude Platform on AWS, and on Claude Models on Google Cloud (Anthropic managed). Memory stores, the beta feature that gives Claude Managed Agents memory lasting across sessions, require that header on those three platforms.

Use it for calls to the store itself, such as `POST /v1/memory_stores/{memory_store_id}/memories`. Session endpoints are different: they use `managed-agents-2026-04-01`, and that includes attaching a memory store to a session. Don't put both values on one memory store request, because the pair returns a 400 error. Amazon Bedrock is the exception to the whole rule, since memory store requests there use `managed-agents-2026-04-01`.